**Q: Does Anthropic suggest a timeline for rolling Claude Cowork out across a company?**

Yes. Anthropic's guide "Deploying Claude across your organization" lays out a six-month framework in three phases, each tied to an adoption level. Evaluate covers Month 1 and gets champions, the early adopters who lead the rollout, to Level 1, where they familiarize themselves with Claude Cowork. Pilot covers Months 2-3 and moves those champions to Levels 2 and 3, building and then scheduling their own skills. Scale covers Months 4-6 and brings the department to Level 4, where what the champions built is provisioned as department plugins for everyone else. Each phase has a different audience, motion and success signal.